A DCF price per share is equity value divided by diluted shares outstanding. Equity value starts from enterprise value, subtracts net debt (total debt minus cash), minority interest and preferred stock, and adds non-operating assets. Enterprise value is the present value of projected free cash flow, each FCFt divided by (1 + WACC)^t, plus terminal value divided by (1 + WACC)^n, where WACC is the weighted average cost of capital. These are the last two DCF steps in `valuation-methodologies.md`, a reference of the initiating-coverage skill in Anthropic's financial-services repository.